**Finding a federation rule's conditions and service account**

To see which service account a federation rule points at, and under which conditions, read two parts of the rule. In the example response of the Claude API's Archive Federation Rule endpoint, the account appears as:

```json
{
  "service_account_id": "svac_01SDCCSbTxrXDpWc1phhtcfK",
  "type": "service_account",
  "service_account_name": "service_account_name"
}
```

The conditions in that example are four keys: `audience`, `claims`, `condition` and `subject_prefix`. On the `FederationRule` object, the account details form the `target` object and the four keys form the `match` object.